**Q: How can I stamp everything Claude Desktop sends to our OpenTelemetry collector with a label such as a department name?**

Use `otlpResourceAttributes`, shown as "Resource attributes" in Claude Desktop on 3P (third-party deployments) and available since version 1.5354.0. The key takes an object of name → value pairs, and those extra attributes are attached to every span, metric and log.

Two names behave specially. An `enduser.id` set in this key takes priority over the signed-in user's identity, so that value is what your collector sees in place of the sign-in identity. A `service.name` set in this key applies to Code sessions only, so don't count on it to relabel the rest of the telemetry.